`delivery_health.traces` is a read-only nested attribute of the `anthropic_telemetry_destination` data source in Anthropic's Terraform provider. It reports the most recent results of delivering spans to an OpenTelemetry destination, in three strings. `last_error` describes the latest failed delivery and is null if none has failed yet. `last_error_at` is the time of that failure and stays null until a delivery first fails. `last_success_at` is the time of the latest successful delivery and is null if none has succeeded yet.